**The `files` target in `claude plugin eval` graders**

For graders in Claude Code's `claude plugin eval`, `files` is the list of paths created during a run. It does not hold what is written inside those files. A grader that targets `files` while expecting file contents fails, which explains a suite that scores zero everywhere even though the correct files were produced. To grade the contents, name the file as the grader's `target` (a `regex` option) or `focus` (an `llm` option):

```yaml
target: { source: file, path: <path> }
```